**Four mistaken assumptions about customer-managed keys for Claude**

Each belief below about customer-managed encryption keys (CMEK) on Claude Platform and Claude Enterprise sounds reasonable and leads to a wrong step.

**"An administrator can switch CMEK on from the Claude Console."**
The organization's Anthropic account team turns CMEK on. Before that, the **Encryption keys** section is absent from the Claude Console, so the request goes to the account team.

**"Every workspace has an Encryption key setting somewhere."**
That setting exists only on workspaces that retain data. If a workspace doesn't retain data, there is nothing to find until **Standard data retention** is selected for it.

**"After a failed add on claude.ai, all the key details must be typed again."**
The message "The encryption key couldn’t be added." reports a failed check on the key, and its cause lies among the verification failures for AWS KMS, Google Cloud KMS or Azure Key Vault. Once the cause is corrected, clicking **Add key** brings back the dialog box with the earlier entries in place. Three actions finish the retry: select the checkbox, click **Continue**, click **Add**.

**"One field is enough to filter Anthropic's expected errors out of AWS CloudTrail."**
Anthropic's key checks produce expected access-denied errors, and the tempting filter matches `requestParameters.encryptionContext.associatedData` against `Y21lay12YWxpZGF0aW9u` and stops there. Any caller is able to send that value, so it doesn't prove who made the call. A correct filter adds two more conditions: `userIdentity.accountId` equal to `915198916910`, and `resources.ARN` equal to the key's ARN, in the form `arn:aws:kms:<REGION>:<AWS_ACCOUNT_ID>:key/<KEY_ID>`.